# Terraform habits to drop for Anthropic's setup file

Engineers who use Terraform daily bring reflexes that are harmful with `customer-bucket-setup-gcs.tf`, the file that creates a Google Cloud Storage bucket for customer-owned storage in Enterprise Frontier Safeguards (beta). Changing what it builds can lose data or cut off Anthropic's access.

**Approving the plan at a glance.** The first apply has one acceptable summary: `Plan: 42 to add, 0 to change, 0 to destroy.` With different counts at `Enter a value:`, decline with `no`, replace the file with a fresh download, and repeat `terraform init` and `terraform apply`. Contact the Anthropic account team if the counts remain off.

**Discarding the working directory.** Retain the entire folder along with the apply command, which follows `terraform init`:

```bash
terraform apply \
  -var "project_id=acme-claude-storage" \
  -var "project_number=123456789012" \
  -var "organization_id=8a3f2c1e-5b7d-4e9a-a1c6-2f4e8d0b7c35" \
  -var "bucket_name=acme-claude-retention" \
  -var "region=us-east5"
```

The Claude Console dialog shows it with your values only until the test passes or the bucket is activated.

**Forcing a grant to be rebuilt.** Neither `terraform taint` nor `terraform apply -replace=...` may be run on a grant.

**Deleting a guard that is in the way.** `prevent_destroy` must not be removed from the file.

**Adapting resources to house style.** The file's rules, roles, grants and labels are to be left unchanged and in place.

**Retiring or swapping keys.** The file encrypts the bucket with a Cloud KMS key. Disable or destroy that key or one of its versions, or strip its grant to Cloud Storage, and the stored objects can no longer be read. Pointing the bucket at a different default key is also prohibited.